Setting up tools for new hires is Ingrid's job at a web agency, and every extra installer or login adds support tickets to her week. Before she recommends an AI coding agent to developers who use JetBrains IDEs, she asks what she would have to roll out. For Claude Agent, Anthropic's case study on JetBrains describes no deployment overhead: there are no separate plugins to install, no authentication flows and no standalone tools to manage. All AI assistance appears in a single chat interface via JetBrains AI Assistant, which the case study says streamlines workflows. Claude Agent comes with the JetBrains AI subscription, so Ingrid's onboarding guide can point new developers to that one chat interface.